**Worked example: reading a Claude Opus 5.5 latency baseline**

The figures here come from the Claude Cookbook's latency guide (November 2, 2026), which ran an insurance agent on the Claude API using Claude Opus 5.5 at its default effort, medium. The tools were simulated and no latency optimization was applied.

**One task.** Quote task Q1-002 took three model calls:

| Call | Wait | Output tokens | Of which thinking |
|---|---|---|---|
| 1 | 1.0s | 108 | 0 |
| 2 | 1.5s | 194 | 0 |
| 3 | 2.6s | 335 | 254 |

A task's seconds are its calls' times to last token (TTLT) added together: 1.0 + 1.5 + 2.6 = 5.1s.

The first visible token is estimated from call 1 alone. Take the time its first token arrived (a thinking token counts), then add its thinking time, which is thinking tokens divided by output speed. Call 1 produced no thinking tokens, so nothing is added, and the 254 in call 3 don't enter this estimate.

**All 154 tasks.** Averaged over three rounds, the baseline was 99.0% correct and took 6.1s at p50 and 11.3s at p90 per task. The first visible token arrived at 0.56s p50 and 0.70s p90. An average task made 3.5 calls, wrote 861 output tokens and cost $0.2512.

**How firm is 11.3s?** It averages 10.6s, 11.2s and 12.2s, which lie 1.6 seconds apart under the same configuration. A new setup whose p90 looks a second lower could fall inside that range, so a change is treated as significant only when a bootstrap test yields p < 0.05.